**Where did my interactive pages go? Since Claude Desktop switched from our cloud provider to Claude Enterprise, the Artifacts page doesn't show them.**

Those are live artifacts, and the migration from a cloud provider to Claude Enterprise doesn't include them. For that reason the **Artifacts** page in Claude Enterprise doesn't list them. They haven't been deleted, though. Their files stay on your computer, by default in `~/Claude/`, so look there first. More generally, the migration never changes or deletes the data of Claude (third-party), which is the name for the Claude Desktop app on your cloud provider.